**`expected_content_sha256` on Delete a Memory (Amazon Bedrock)**

`expected_content_sha256` is an optional string query parameter of Delete a Memory, a beta endpoint of the Claude API on Amazon Bedrock that removes a memory from a memory store. When it is present, the memory is deleted only if its current `content_sha256` equals the supplied value. The value is written as 64 lowercase hexadecimal characters. A mismatch produces HTTP status 409 and no deletion, and a request without the parameter deletes unconditionally.